**URLs that come from custom tools' results**

Results returned by custom tools can contribute URLs for a Claude Managed Agents agent's `web_fetch` tool to fetch, and Terraform can report which custom tools count. If nothing was set, the reported value is null, meaning that the results of every custom tool are allowed to contribute. The public beta Anthropic Terraform provider surfaces this in its `anthropic_beta_agent` data source as the read-only `client_tool_results` attribute, located under `tools.agent_toolset_20260401.configs.web_fetch.url_sources`.